Pastor Adeyemi worries that a devotional generated from her sermon would read like a machine wrote it and that her congregation would not recognize her in it. She asks why one sermon tool picked the model it did.

At Pulpit AI, which went on to integrate Claude Sonnet, it was CTO Andy Waters who suggested trying Claude. His explanation in Anthropic's case study speaks to her concern: "We chose Claude for its superior ability to parse theological ideas without sounding robotic or obviously written by AI. Our customers noticed the improvement, noting that Claude sounds human and can adopt the 'voice' of the preacher."

The judgment is Waters's, together with his report of what customers said. The improvement was relative to the LLM (large language model) that Pulpit AI used earlier, which often produced robotic-sounding content.